A feature flag in a real-estate chat assistant decides, request by request, whether a backup model may answer. When the flag flips in the middle of a buyer's conversation, the next turn fails with a 400 error and the code `thread_fingerprint_mismatch`.

The assistant combines message threads (beta header `message-threads-2026-08-12`), which keep the conversation on the server, with server-side fallback, set through the `fallbacks` parameter. The two work together on the Claude API, but whether a thread uses fallback is settled on its create request. Either all requests of the thread include `fallbacks` or none of them do. A continue request that introduces the parameter, or stops sending it, gets that 400.

Read the flag once, when the thread is created, and store the result with the conversation. The value of `fallbacks` may still differ from one request to the next.